**The `claude_code` preset in the Claude Agent SDK**

The `claude_code` preset gives a Claude Agent SDK agent the system prompt that the Claude Code CLI uses. It contains tool usage instructions together with security and safety instructions. The preset is selected by passing an object with a `type` and a `preset` field to the SDK's system prompt option, whose name differs by language.

TypeScript:

```typescript
systemPrompt: { type: "preset", preset: "claude_code" }
```

Python:

```python
system_prompt={"type": "preset", "preset": "claude_code"}
```